STDIO and StreamableHTTP are the two Model Context Protocol (MCP) transports taught in the Claude Academy course "Model Context Protocol: Advanced Topics". The course gives them unequal space. STDIO gets a single lesson, "The STDIO transport". StreamableHTTP gets three: "The StreamableHTTP transport", "StreamableHTTP in depth" and "State and the StreamableHTTP transport", the last of which takes up the subject of state.